**Q: I only care about how well the retrieval step does in the claude-cookbooks RAG example. I believe it can be evaluated on its own with Promptfoo, correct?**

Correct. Anthropic's Retrieval Augmented Generation (RAG) cookbook gives a separate command for evaluating the retrieval system's performance in isolation. Run it from the `evaluation` directory:

```
npx promptfoo@latest eval -c promptfooconfig_retrieval.yaml --output ../data/retrieval_results.json
```

The command uses the `promptfooconfig_retrieval.yaml` config and saves its results to `../data/retrieval_results.json`. Define the `ANTHROPIC_API_KEY` and `VOYAGE_API_KEY` environment variables first, since the cookbook requires both before an evaluation is run.